# Sharing and Invitation Changes in the Compliance API Activity Feed

The Compliance API endpoint `GET /v1/compliance/activities` lists activities for the authenticated tenant. When organization settings change, the feed reports a `ClaudeOrganizationSettingsUpdated` activity. Its `updates` array holds entries that each describe a setting. An entry's `type` string names the setting, and most entries add two optional, nullable fields: `previous_value` for the state before the change and `current_value` for the state after it.

Several update types concern sharing in Claude.ai, and all of them carry booleans. Integration sharing appears as `claude_ai_integration_sharing_enabled`. Chat sharing is covered by two types: `claude_ai_chat_sharing_enabled` for the chat sharing setting, and `claude_ai_chat_external_sharing_enabled` for external chat sharing, which means inviting addresses outside the organization.

Two further boolean types relate to Claude Code sessions and have similar names. The type `claude_ai_ccr_sharing_enabled` reports a change to the Claude.ai setting for sharing remote Claude Code sessions. The type `claude_ai_ccr_support_sharing_enabled` reports a change to the setting for Anthropic support access to Claude Code sessions.

An entry showing external chat sharing being switched off looks like this:

```json
{
  "type": "claude_ai_chat_external_sharing_enabled",
  "previous_value": true,
  "current_value": false
}
```

The allowed invite domains setting has a different shape. Its type is `allowed_invite_domains`, and its two values are arrays of strings, or null, instead of booleans. Comparing the arrays shows which domains were added and which were removed.